**Sandbox `reason` `unsupported` (Claude Desktop SSH sessions)**

`unsupported` is the sandbox status `reason` for an SSH host whose operating system Claude Code has no sandbox for, such as Windows. Claude Desktop 2.26454.0 or later runs the check, and the session displays: "Your organization's sandbox isn't running on `<host>`. Claude Code has no sandbox for that operating system". The fix is to use a macOS or Linux host.